Before tidying up her team's Anthropic setup, Aiko wants to know whom to ask about a token issuer she does not recognize: who added it, who touched it last, and when.

Each issuer returned by the `anthropic_federation_issuers` data source, part of the Anthropic Terraform provider, carries that history in read-only String attributes. `created_at` records when the issuer was created, and `updated_at` records when it was last updated. Three more attributes identify the actor: `created_by_actor_id` for the one that created it, `updated_by_actor_id` for the one that last updated it, and `archived_by_actor_id` for the one that archived it. Each holds a tagged ID prefixed `user_` or `svac_`.

```hcl
data "anthropic_federation_issuers" "all" {
  include_archived = true
}

output "creators" {
  value = { for i in data.anthropic_federation_issuers.all.items : i.id => i.created_by_actor_id }
}
```

The update attributes describe only the latest update.